On Claude Models on Google Cloud (Anthropic managed), API tracing became available on December 15, 2026. Setup required the `roles/claude.admin` role. A person with that role added an OpenTelemetry destination, using either the Claude Console or the Admin API. The API then exported spans for the requests to that destination.